**Our agent was paused over a long break on self-hosted Claude Managed Agents. Anything time-based that could bite us when we switch it back on?**

Two things. The agent's scheduled deployments begin starting sessions again after the unpause, so pause or archive any that shouldn't run before you send the request.

The other is idle time, which can keep counting during a pause. A session past its idle limit can lose `/workspace` soon after you unpause. To reset the idle time, an administrator sends a no-change update to each idle or `paused` session, once the agent is `paused` and just before unpausing. With the Python SDK:

```python
client = Anthropic()

for session in client.beta.sessions.list(
    agent_id="agent_local_011CYm1BLqPXpQRk5khsSXrs", statuses=["idle"]
):
    print(session.id, client.beta.sessions.update(session.id).updated_at)
```